**Q: A bracketed line saying `[Advisor output truncated at max_tokens=2048.]` showed up at the end of some advice. Who added that, and is it meant for me?**

The Claude API added it. When the advisor model in the beta advisor tool (`advisor_20260301`) hits the cap you configured, the API appends that marker to the advice text, with your own cap value in it. The purpose is to put the truncation notice into the executor model's context, so the executor learns that the guidance is partial.

Your client sees the marker as well when the advisor returns a plaintext `advisor_result`, which is why you noticed it. The marker appears only if `max_tokens` is set on the advisor tool definition in the Messages API request; with no cap on the tool, it is never added.